Rosa directs a small theater and is juggling a spring production and a fundraising drive. She wants Claude to know the background of each, keep the two apart, write in a different tone for each, and let her staff see the fundraising conversations.

Anthropic's "Skills explained" guide (March 5, 2026) lists four reasons to choose Claude Projects, which are self-contained workspaces with their own chat histories and knowledge bases. Persistent context means background knowledge that should inform every conversation. Workspace organization means separate contexts for different initiatives, so Rosa would create one project per effort. Custom instructions set a project-specific tone, perspective or approach. Team collaboration gives shared knowledge and conversation history, and it carries a condition: it is on Team and Enterprise plans. Projects themselves are on all paid plans, but sharing with her staff depends on having one of those two.